`type: "anthropic"` marks an entry in a Claude Managed Agents agent's `skills` array as one of Anthropic's pre-built skills. With this type, `skill_id` holds the skill's name, such as `"xlsx"`, `"docx"`, `"pptx"` or `"pdf"`. The pre-built skills cover common document tasks in Excel, Word, PowerPoint and PDF. In Python, an entry for the PowerPoint skill looks like this:

```python
{"type": "anthropic", "skill_id": "pptx"}
```